Priya maintains a script that sets up tools for new Slack channels at a logistics company. Her error handler searches response text for words like "scope" and "limit", and it keeps misreading failures.

The Claude Tag API, in beta for organizations on a Claude Enterprise plan, gives her a better field to read. It manages bundles, which are sets of credentials, domain entries and instructions for Claude that get attached to Slack channels. Its endpoints sit under `https://api.anthropic.com/v1/organizations/claude_tag`. Some errors from them carry a code in `error.details.error_code` that names the cause. For example, `api_key_scope_missing` means the key lacks a needed scope, and `bundle_limit_exceeded` means the organization has 400 or more bundles.

Priya should branch on that field and keep a fallback path, because not every error has a code. A `404` can arrive without one.